`ResultError` in the Python Agent SDK is a subclass of `ProcessError`, and its message carries the error text. Because of that inheritance, `except ResultError` must appear above `except ProcessError` in a `try` block around `query()`. In the reverse order, the `ProcessError` clause matches first and the `ResultError` clause never runs. The SDK must be 0.2.140 or later to catch `ResultError`.

```python
from claude_agent_sdk import query, ProcessError, ResultError


async def main():
    try:
        async for message in query(prompt="Hello"):
            print(message)
    except ResultError as e:
        print(f"Query ended with an error result: {e}")
    except ProcessError as e:
        print(f"Process failed with exit code: {e.exit_code}")
```